**Python example for paging through one agent's sessions in Claude Managed Agents?**

Call `client.beta.sessions.list` with an `agent_id`, then pass the returned `next_page` cursor as `page`. Managed Agents is in beta. Here `client` is your API client, `agent` is an existing agent, and `limit=1` keeps pages small so that results span several of them:

```python
first_page = client.beta.sessions.list(limit=1, agent_id=agent.id)
second_page = client.beta.sessions.list(
    limit=1, agent_id=agent.id, page=first_page.next_page
)
for listed_session in second_page.data:
    print(f"{listed_session.id}: {listed_session.status}")
```

The sessions on a page are in its `.data` attribute. In Python, `next_page` is `None` on the last page and `prev_page` is `None` on the first. Passing `page=second_page.prev_page` takes you back. If you only need to move forward, skip the cursors and iterate directly over the page object.